**`server.addTool` in the MCP Kotlin SDK**

`server.addTool` registers a tool, meaning a function that an LLM can call with user approval, on a `Server` instance in the Model Context Protocol (MCP) Kotlin SDK. It takes a `name`, a `description` and an `inputSchema` built with `ToolSchema`. The trailing lambda is the tool execution handler: it receives the `request`, runs the tool's logic and returns a `CallToolResult`. This example targets SDK version 0.16.0, and `getAlerts` is the weather server's own helper on its HTTP client.

```kotlin
server.addTool(
    name = "get_alerts",
    description = "Get weather alerts for a US state. Input is a two-letter US state code (e.g. CA, NY)",
    inputSchema = ToolSchema(
        properties = buildJsonObject {
            putJsonObject("state") {
                put("type", "string")
                put("description", "Two-letter US state code (e.g. CA, NY)")
            }
        },
        required = listOf("state"),
    ),
) { request ->
    val state = request.arguments?.get("state")?.jsonPrimitive?.content
        ?: return@addTool CallToolResult(
            content = listOf(TextContent("The 'state' parameter is required.")),
            isError = true,
        )

    val alerts = httpClient.getAlerts(state)
    CallToolResult(content = alerts.map { TextContent(it) })
}
```